Prompt caching delivers its saving through repeated reads, so content that is re-read only a few times saves less. In Anthropic's Claude Managed Agents test on Claude Haiku 5.5, the median session had 4 requests. Most input tokens came in as tool results on the second or third request, which left only one or two cache reads afterward. The caching factor, meaning uncached token cost divided by cached token cost, came to 1.7 for the October 7, 2026 run and 1.7 again for a run on October 8.